**Q: We just moved to a frontier Claude model and I see three commands in the claude-api skill. Which one do I run first?**

Anthropic suggests starting with /claude-api prompt-audit after such a migration. It scans the prompts, skills and tool descriptions in your working directory, whether that is application code calling the Claude API or Claude Code's configuration such as CLAUDE.md and skills, and removes common anti-patterns that hobble frontier models. Choose /claude-api cost-optimize when your application uses the Claude API and you want a cost audit; it applies prompt-audit and also checks prompt caching, batching unattended work and bounding output. Use /claude-api hillclimb when you have an evaluation and want an iterative search over cost and performance.